A designer is sketching the screen that people see just before entering a language-exchange call on iPhone, and he asks the engineer what information the app has to pass along to get someone into the right room. The engineer checks the Zoom plugin's iOS Video SDK lifecycle guide in the anthropics/knowledge-work-plugins repository. Its third operational step reads: "Join session with session name/topic and display name." So two values go into the join: a session name or topic, and a display name for the person joining. The guide places this step after the app has requested a token from its backend and has initialized the Zoom Video SDK with delegates attached. The designer now knows the pre-call flow must end with both values available, and the engineer knows to supply them at the join step.